**What good is a setback supposed to do, according to the Bio-Research plugin from Anthropic?**

Five benefits appear in the plugin's Adversity Response Planning skill as its case that adversity is opportune. A setback forces deep thinking about alternatives. It removes sunk-cost bias, since the original path is blocked anyway. The skill also says that adversity often leads to better projects than the original plan, with "often" being its own qualifier. The last two benefits concern the researcher personally, who develops critical problem-solving skills and becomes resourceful.